One troublesome event will not get a Claude Managed Agents webhook endpoint shut off. What Anthropic measures is how long failures continue without a break, not how many deliveries went wrong, and any `2xx` reply starts that time window over. Only an unbroken stretch of failure that lasts long enough disables the endpoint under this rule, leaving `disabled_reason` set to `auto-disabled after sustained delivery failures`.